**How do I score a proposed two-model architecture fairly? I'm unsure what counts as a win in a Claude cost study.**

Put it up against the model×effort frontier. An eval-driven cost-reduction search maps that frontier earlier (Step 2) by measuring cost and score for combinations of model and effort level, and it shows the best trade-offs available from one model working alone. Your architecture has to answer one question: does this beat what the effort dial gives for free? Changing effort on a single model needs no second model at all, so a team that lands on or behind the frontier has not cleared the bar. In measured comparisons on representative benchmark evals, one strong model at the right effort beat every team shape, so expect a demanding test.